# Launch checklist: OpenTelemetry for a Python environment worker

Work through this list before relying on traces from a Managed Agents self-hosted sandbox. There, your sandbox runs the agent's tools, so tool spans come from the Anthropic SDK and not from the Claude API. The environment worker emits them in the Python, TypeScript, and Go SDKs.

**1. Tracing is set up in the worker's own process.** Install the latest SDK, and register a tracer provider (the object that creates spans and hands them to an exporter) before the first call. A console exporter gives a quick test:

```python
from opentelemetry import trace
from opentelemetry.sdk.trace import TracerProvider
from opentelemetry.sdk.trace.export import ConsoleSpanExporter, SimpleSpanProcessor

provider = TracerProvider()
provider.add_span_processor(SimpleSpanProcessor(ConsoleSpanExporter()))
trace.set_tracer_provider(provider)
```

**2. Spans actually print.** If none do, confirm the registration order, run `pip install --upgrade anthropic`, and make sure that `ANTHROPIC_OPEN_TELEMETRY` isn't `false`.

**3. The sandbox can reach the destination.** After switching to an OTLP exporter, allow network traffic from the sandbox to your observability platform or OpenTelemetry Collector.

**4. The trace has the expected shape.** Each work item gets one `anthropic.environment.work` span. Inside it are a span for each tool that the worker ran and a span for each request that it sent. For a request that delivers a tool result, the API span is nested under the SDK span.

**5. Requests carry `traceparent`.** The SDK writes trace context headers with your application's propagator. Register the W3C trace context propagator if the header is missing. A propagator that also writes baggage (key-value pairs in the `baggage` header) makes the SDK send that baggage to the API as well. Register only the W3C trace context propagator to leave baggage out.